`input_schema` is the part of a Claude Messages API tool definition that lists the tool's parameters in JSON Schema. Each parameter has a name, a type, and its own description. The `required` list says which parameters must be given. In the schema below, `project_id` is a string parameter whose description spells out the expected format, and it is required.

```json
"input_schema": {
  "type": "object",
  "properties": {
    "project_id": {
      "type": "string",
      "description": "Full Meridian job number in the format MEG-YYYY-NNNN, e.g. MEG-2026-0142."
    }
  },
  "required": ["project_id"]
}
```